The mock store was fine for a demo, but an integrations engineer at a furniture seller now wants the hosted agent working against the company's real catalog and its own memory storage. The merchant-mcp-server in Anthropic's anthropics/commerce-agents repository supports this through `build_server`, which takes a custom backend and a custom memory store:

```python
from merchant_mcp_server import build_server

server = build_server(backend=MyMerchantBackend(), memory_store=MyMemoryStore())
server.run(transport="streamable-http")
```

Here `MyMerchantBackend` stands for his `MerchantBackend`, the layer between the tools and his systems, and `MyMemoryStore` for his memory store. Streamable HTTP is the transport over which the hosted agent calls the server. `build_server` also accepts a `MerchantAgentConfig` and a `memory_write_filter`. A config passed in is used as given.